`/loop` is a Claude Code command for recurring work that runs in the current CLI session. Its best use is quick polling while a session is open. It is one of four scheduling options in Claude Code, and the other three execute elsewhere: cloud scheduled tasks in the cloud, desktop scheduled tasks on your machine via the desktop app, and GitHub Actions in your CI pipeline.

```text
/loop
```